**Q: Why does Claude Code reject `claude plugin marketplace add gitlab.example.com/team/plugins`?**

With no scheme in front, a bare host like that is read as the GitHub `owner/repo` shorthand, and it isn't a valid one, so the add fails. The error message names the two fixes: add `https://`, or use a local path.

On a self-hosted git server, append `.git` as well if you want the repository cloned. Without it, Claude Code would fetch that `https://` URL as a `marketplace.json`.

```bash
claude plugin marketplace add https://gitlab.example.com/team/plugins.git
```

If you meant a folder on disk, write the path starting with `./`, `../`, `/`, or `~/`.